Anyone writing the state file for a hillclimb eval report on Claude Platform follows three format conventions. The content is JSON. Keys use `snake_case`, as in `perf_fields` and `metrics_md`. The sequence of items in an array is kept as written. The file, `state.json`, declares which version of the format it uses through a top-level key called `schema`, and for version 2 the value of that key is the string `"hillclimb/v2"`.